Enterprise Frontier Safeguards (EFS) affects the Compliance API of a linked Claude Console organization, meaning a workload organization that sits under a Claude Enterprise parent organization. Once that organization accepts the EFS and Enterprise Data Controls terms, the Compliance API turns on and begins recording the organization's activity. The change is confined to the accepting organization: neither the parent nor the other organizations under it are switched on. The organization has no way to turn the Compliance API off by itself.